Spotify Ads by Markifact is a plugin in the Claude marketplace for working with Spotify's advertising from inside Claude. It covers three kinds of work: creating Spotify Ads, managing them, and reporting on them. Markifact's marketplace listing sets one condition on all of this, which is that every change waits for the user's approval, so an edit proposed in Claude is held until the user agrees to it.